Maintaining a fitness-coaching chat, a Python developer keeps a checklist of which settings to repeat on follow-up calls and which to strip, and still gets 400 errors after each refactor.

The checklist reflects the rules of message threads, a beta Claude API feature that sends only new messages after the first turn. The SDK thread helper applies those rules itself. It leaves `system` and `tools` out of continue requests and resends the fixed fields, such as `model` and the top-level `cache_control`, on every turn. It also adds the `message-threads-2026-08-12` beta header.

```python
client = anthropic.Anthropic()

thread = client.beta.messages.thread(
    model="claude-opus-5-6",
    max_tokens=1024,
    cache_control={"type": "ephemeral"},
    system="You are a running coach.",
)
thread.send({"role": "user", "content": "Plan my first 10K."})
reply = thread.send({"role": "user", "content": "I can run three days a week."})
```

The helper holds the conversation only in memory, so chats that must outlive the process need a separate copy.